In what order do the changes go? A developer at a crossword-hint service has an activated Amazon S3 bucket that no Claude workspace uses yet, IAM roles made with the company's own tooling, and a different KMS key to adopt.

This is customer-owned storage under Enterprise Frontier Safeguards (beta), where the bucket's registration with Anthropic is called External Storage. The sequence opens and closes on that registration:

1. Delete the existing External Storage.
2. Give every role except `media-erasure` use of the new key, including where the `transcripts` and `review` write conditions name it.
3. Allow Amazon S3 to call `kms:GenerateDataKey` in the new key's policy.
4. Point default encryption at the new key's ARN. The key must meet the own-tooling key requirements.
5. Register the bucket again, then activate it.

Roles from Anthropic's CloudFormation template or Terraform file have no supported way to use another key.